**Q: I opened Claude Academy's "Collaborating with AI" page and there's a lot on it. Which one teaches the basics?**

Pick "AI Fluency: Framework and foundations". It appears under "Start here" in the "Collaborating with AI" collection, and it is the resource that teaches the framework itself. Its goal is to help you collaborate with AI in four ways: effectively, efficiently, ethically, and safely.

The method it uses is the 4D framework, named for its four parts: Delegation, Description, Discernment, and Diligence. The other "Start here" resources are narrower. One is a quick reference to AI fluency behaviors with tactics to try, and the other covers writing a disclosure of how you used AI in your work.